After a merger, a sports-ticketing business runs its fan app on Google Cloud and its stadium back office on Azure. Each half wants Claude, and neither wants to change who sends its invoices. Both can use Claude while keeping the account and billing they already have.

For the fan app, the offering is Claude Models on Google Cloud. It is operated by Anthropic or Google, and it is billed through Google Cloud.

For the back office, the offering is Microsoft Foundry. It provides Claude through Azure-native endpoints, and it is billed through the Azure Marketplace.

In practice the fan-app team sees Claude usage in its Google Cloud billing, and the stadium team calls Azure-native endpoints and pays through the Azure Marketplace. Neither half has to move to the other's cloud to reach Claude.